A workload that needs more than 200K tokens of context, or more than 64K output tokens from one synchronous Messages API request, exceeds what the deprecated Claude Opus 4.5 allows. Its 200K-token window holds about 150k words. Five times that context in tokens (1M) and twice that synchronous output (128K) come with every model in the current lineup: Claude Fable 5.2, Claude Opus 5.6, Claude Sonnet 5.6 and Claude Haiku 5.5.